Sarah Kummerfeld, Chief Scientific Officer of the Garvan Institute of Medical Research, worked on protein structure prediction twenty-five years before her customer Q&A with Anthropic. She recalled that the work already used machine learning, that it got about 60% accuracy, and that she and her colleagues thought they were doing pretty well. Models had since become so much better, she said, that protein structure can be predicted with machine learning without doing an experiment.